Holding a Linux command inside its assigned namespaces takes two measures. First, a filter refuses `setns`, `mount`, `umount2`, `pivot_root`, the newer mount calls, and `unshare` or `clone` carrying the user- or mount-namespace flag, all with `EPERM`; `clone3` gets `ENOSYS` so that libc and language runtimes fall back to `clone`. Second, `user.max_user_namespaces` is zero in the helper's own user namespace. Both belong to the seccomp isolation layer in Anthropic Sandbox Runtime (srt), where that filter sits next to the Unix-socket filter.